Turn-scoped system messages render according to their position in `messages`. They are `role: "system"` messages with `clear_at: "next_user_message"`, a Claude Messages API beta (header `mid-conversation-system-clear-at-2026-08-21`). Take a later step of an agent loop:

- `messages[3]` is a turn-scoped reminder that rendered on the earlier request.
- `messages[4]` is an assistant turn with a thinking block and tool calls.
- `messages[5]` is a user message with tool results, which clears `messages[3]`.
- `messages[6]` and `messages[7]` are turn-scoped messages, and both render, in order.

The cleared reminder stays in the array, so the conversation before the thinking block in `messages[4]` is unchanged.